**Exam practice: choosing a Claude model for cost, with model answers**

**1. A team compares three Claude models on its median task and picks the cheapest. Critique the method.**

On a typical task every model looks similar, so the cheapest appears best. The bill is set by the tasks the cheap model fails, which makes the hardest tenth of the workload the proper comparison set. Failures are not even required for the tail to dominate: two problems carried 43% of the spend in one 20-problem research run.

**2. Which work suits the smallest Claude model?**

High-volume work whose outputs can be checked. Long agentic loops do not suit it. On knowledge questions in Anthropic's runs, it cost a fraction as much per question as the model one tier below Claude Fable 5.1, with markedly lower accuracy.

**3. Give evidence that a newer model can fail to save money.**

At its default effort (the setting that trades cost for intelligence), Claude Fable 5.2 cost more per solved task than Claude Fable 5.1 on a coding benchmark. On one research benchmark Claude Fable 5.2 was cheaper per task but scored lower. An upgrade has to be measured on the workload that will run it.

**4. Where does model choice belong in a cost-reduction plan, and what is the exception?**

It belongs after every lever that leaves the intelligence ceiling untouched, because the model constrains that ceiling. The exception is a project that has an eval and runs a hillclimb loop, meaning one change at a time, kept or reverted against the eval. Such a project explores model and effort combinations early, since the eval can reveal that a stronger model at lower effort is the cheaper option. With no eval that case cannot be seen, and a swap stays the riskiest change.